**A defined job or an open invitation**

Some teams want Claude to pick up only certain messages without a tag, and others are happy to hear from it any time it has something useful to add. Both are possible. For the first, describe a job in the channel that states which messages Claude should take; for the second, tell Claude to chime in when it can help. With Claude Tag, how proactive Claude is remains the user's decision.